**Q: I administer our firm's Ontra account. My understanding is that connecting Ontra to Claude won't let a colleague see records they're blocked from in Ontra today. Correct?**

That matches what Ontra's listing in the Claude marketplace says. The connection runs through the Ontra MCP Server, which lets people query Ontra data directly from Claude and other AI tools, and the listing states: "Results respect your existing Ontra permissions, so users only see data they already have access to." In practice, the permissions already set in Ontra decide what comes back from a query. By the listing's account, a colleague who lacks access to certain data in Ontra does not gain a view of it by asking through Claude.